**Why a client never replies to an MCP notification**

When a Model Context Protocol (MCP) server announces a change, for example with `notifications/tools/list_changed`, it waits for no answer and the client sends none back. A request such as `tools/call` works differently: it has a unique `id` so that the response can be matched to it. A one-way announcement has nothing to match, so it carries no `id` field. MCP takes this behavior from the notification semantics of JSON-RPC 2.0.